**Comparing the two Claude for Teachers plans**

Anthropic offers Claude for Teachers in two plans, one for individual US K-12 teachers and one for US K-12 schools and districts. Both are listed as free. They differ mainly in who manages the accounts and which terms apply.

| | For US K-12 teachers | For US K-12 schools and districts |
|---|---|---|
| Price | Free | Free |
| Who is covered | Verified teachers across US school systems | Every educator on the school or district domain |
| Accounts | A free account with access to premium Claude features | Centrally managed accounts with enterprise-level features like role-based access controls and single sign-on (SSO) |
| Terms | FERPA-aligned terms | School- or district-wide K-12 terms and a student data privacy agreement |
| Training statement | "Models are never trained on your conversations" | "Models are never trained on your conversations" |

The teacher plan also lists two teaching features by name. The first is Skills for teaching workflows. The second is connectors to evidence-based curriculum, including Learning Commons, through which Claude reaches state academic standards.

The school and district plan brings Claude for Teachers to staff under accounts that leaders manage themselves. Its coverage follows the domain, so each educator on the school's or district's domain is included.

Several conditions accompany the offer. Signing up by June 30, 2027 gives a full year of free access. Extra usage limits apply, the prices shown do not include applicable tax, and Anthropic can change prices and plans at its discretion.